**`client.beta.messages.tool_runner()` with MCP tools in Python**

`client.beta.messages.tool_runner()` creates the Anthropic Python SDK's tool runner, which handles tool execution automatically. It accepts Model Context Protocol (MCP) tools once `async_mcp_tool` has converted them. In this async code, `client` is `AsyncAnthropic()` and `mcp_client` is an initialized MCP `ClientSession`:

```python
from anthropic.lib.tools.mcp import async_mcp_tool

tools_result = await mcp_client.list_tools()
runner = client.beta.messages.tool_runner(
    model="claude-opus-5-6",
    max_tokens=1024,
    messages=[
        {"role": "user", "content": "What tools do you have available?"},
    ],
    tools=[async_mcp_tool(tool, mcp_client) for tool in tools_result.tools],
)
final_message = await runner.until_done()
```

Awaiting `runner.until_done()` returns the final message.